Not having an eval handy does not rule out the live sweep, since the airline domain of Sierra's tau2-bench can stand in. Claude Code handles the install by reading `TAU_BENCH_SETUP.md` and following it. After the smoke test passes, the user runs `cd tau2-bench`, launches Claude Code in that directory, and asks the `eval-audit-and-sweep` skill to leave out the audit and sweep taubench airline. Anthropic's "Picking the Right Model" workshop labels this route Option B.